**I assumed every task in the initiating-coverage skill runs the same prerequisite check. Is that how it works?**

No. In the initiating-coverage skill from Anthropic's financial-services repository, which produces equity research initiation reports, the input verification checklist differs for each of the five tasks:

- Task 1 (company research): no verification is needed, because the task is independent.
- Task 2 (financial modeling): check that historical financials are available.
- Task 3 (valuation analysis): check that the financial model exists and is accessible.
- Task 4 (chart generation): check that both the Task 2 model and the Task 3 valuation exist.
- Task 5 (report assembly): check that Tasks 1, 2, 3 and 4 are all complete.

Only Task 5 has to confirm the whole chain of earlier work.